A vendor sells a spend-monitoring dashboard to companies that use Claude. For one customer the "by API key" panel is all blanks, and for another the "by Slack channel" panel is. Neither request failed.

The customers have different organization types. The Usage and Cost Analytics API, in beta, serves Claude Console and Claude Enterprise organizations through the same endpoints, but not every dimension applies to both. `model` and `actor` (the identity behind a request) work for every organization. `api_key_id` is among those limited to Claude Console organizations, and `slack_channel_id` is among those limited to Claude Enterprise organizations.

An inapplicable dimension is generally `null` on every row, and filtering on it matches nothing. A few dimensions, such as `organization_id`, return an error instead. The vendor can hide each panel by organization type and build shared panels on `model` and `actor`.